To have work run on a schedule inside a Claude Code project, ask Claude for it in that project; the feature is in public beta on Pro, Max, Ultra, Team, and Enterprise plans. The runs happen as threads belonging to the project, while tasks you scheduled outside any project carry on independently. What Claude sets up for the request is a cloud scheduled task, and you find it in the project's **Scheduled tasks** view.